A computer science student is building a live subtitle overlay for Zoom lectures as a Windows course project. Each piece of automatic speech-to-text that reaches his program carries a label, and he wants to know what each label says happened to the text.

The label is an operation type. The captions guide for the Windows Zoom Meeting SDK, included in the Zoom plugin in anthropics/knowledge-work-plugins, shows it as this enum:

```cpp
enum SDKLiveTranscriptionOperationType {
    SDK_LiveTranscription_OperationType_None = 0,
    SDK_LiveTranscription_OperationType_Add,      // New text added
    SDK_LiveTranscription_OperationType_Update,   // Text updated
    SDK_LiveTranscription_OperationType_Delete,   // Text deleted
    SDK_LiveTranscription_OperationType_Complete, // Sentence complete
    SDK_LiveTranscription_OperationType_NotSupported
};
```

`None` has the value 0. `Add` marks new text, `Update` marks text that changed, `Delete` marks removed text, and `Complete` marks a finished sentence. The last value is `NotSupported`. He can read a message's type with `GetMessageOperationType()` and decide how the overlay responds.